**Q: We tag our businesses in Middesk and store our own reference numbers as external IDs. I assume the Claude plugin can only find a business if I type its name?**

No, names are one of three ways to search. The `lookup` component of the Middesk plugin for Claude finds businesses in the user's Middesk account by name, by tag, or by external ID, so both your tags and your external IDs work as search keys. After the search, `lookup` gives full detail on whichever business you mean. According to the plugin's listing in the Claude plugin marketplace, that detail includes the business's status, addresses, formation and review.